Claude for iOS can add to-do items and shopping items directly to an existing list in the Reminders app. With a recipe in the conversation, a user can ask Claude to pull out all the ingredients, organize them by store section and add them to the grocery list in Reminders. The same prompt can request a separate reminder, such as one to go to the grocery store after work.